**`BetaAnalyticsArtifactActivity` (Claude API, beta organization Analytics)**

`BetaAnalyticsArtifactActivity` is an object in the Claude API's beta organization Analytics API. It describes artifact-creation activity for one bucket on a given day. A bucket here is a pair of values, (`artifact_type`, `is_shared`): the type of artifact combined with whether it is shared or private. One object therefore covers a single such pair for a single day.

```
BetaAnalyticsArtifactActivity object
```